An aquarium-care chatbot validates its settings with a home-made rule: Opus outranks Sonnet, Sonnet outranks Haiku, and a model may take planning help only from an equal or higher rank. The rule blocks combinations that work and approves one that fails.

The Claude API advisor tool (beta `advisor-tool-2026-03-01`) requires the advisor (the tool's `model`) to be at least as capable as the executor (the request's `model`), but the family name does not reveal which pairings qualify:

| Executor | Advisor | Result |
|---|---|---|
| `claude-opus-4-6` | `claude-haiku-5-5` | Accepted |
| `claude-opus-4-6` | `claude-sonnet-5` | Accepted |
| `claude-opus-4-8` | `claude-sonnet-5-5` | Accepted |
| `claude-sonnet-5` | `claude-opus-4-6` | Not accepted |
| `claude-haiku-5-5` | `claude-opus-4-6` | Not accepted |

A Haiku model can therefore advise an Opus model, while an Opus model can be refused as advisor to a Haiku model. The validator should hold an explicit list of advisor IDs for each executor ID, since an invalid pairing returns `400 invalid_request_error`.